A developer at an architecture firm asked an agent to produce a cost summary. The agent reported that it was finished, and now he needs to get the document out of the sandbox and into his own application.

Claude Managed Agents has a convention for deliverables. The agent writes its outputs to this directory in the session's sandbox:

```
/mnt/session/outputs/
```

He then fetches them through the Files API, scoping the request to that session with a query parameter:

```
?scope_id=<session_id>
```

In practice he asks the agent to save the summary under `/mnt/session/outputs/`, then uses the session's ID in `scope_id` to retrieve it. Timing matters, since files a session produced are deleted along with the session. He should download the summary before deleting the run.